**Q: How does Anthropic know that a key sitting in my cloud account belongs to my organization? Just curious what links the two.**

The key itself carries the link. With customer-managed encryption keys (CMEK), you put your Anthropic organization ID on the key, and that ID ties the key to your organization. Where it goes depends on your key management service (KMS): a key policy condition, a label, or a tag. The CMEK setup instructions for your KMS show the exact spot.

Claude Platform on AWS is the exception. There, the key policy names your AWS account instead of your organization ID. Where the organization ID is required, a key without it fails Anthropic's check when you click **Verify**, or **Add** on Claude Enterprise.